One thousand domestic workers were asked two things before any tool existed: which problem needed solving, and whether AI had any place in the answer. A 2024 trip to San Francisco followed, in which home care council members met technology companies, and a national assembly then heard their findings and ratified core principles. According to Anthropic's case study, this was how the National Domestic Workers Alliance arrived at Ask Aya, its support tool built on Claude.